Priya, a hobbyist web developer, opens an interactive artwork file and wants to know where the drawing library comes from and where to find the drawing logic.

The algorithmic-art skill in the anthropics/skills repository gives Claude this single-artifact skeleton, shown here with shortened comments:

```html
<head>
  <script src="https://cdnjs.cloudflare.com/ajax/libs/p5.js/1.7.0/p5.min.js"></script>
  <style>
    /* All styling inline - clean, minimal */
  </style>
</head>
<body>
  <div id="canvas-container"></div>
  <div id="controls">
    <!-- All parameter controls -->
  </div>
  <script>
    // ALL p5.js code inline here
  </script>
</body>
```

The library is p5.js version 1.7.0, served from cdnjs. Styling lives in the inline `<style>` block. The page body has two divs, `canvas-container` and `controls`. The final inline `<script>` holds all the p5.js code: parameter objects, classes, functions, `setup()`, `draw()` and the UI handlers. That last block is where Priya should read.